While planning a remote MCP server for his university lab, Andrei finds an old note from a former student suggesting SSE as the way for clients to connect. He wonders whether to follow it. The quick reference in the mcp-builder skill's MCP server best practices document, in Anthropic's anthropics/skills repository, says to avoid SSE as a transport because it is deprecated in favor of streamable HTTP. The two transports it recommends are streamable HTTP, for remote servers and multi-client scenarios, and stdio, for local integrations and command-line tools. Since the lab's server will be remote and shared by several people, Andrei drops the SSE idea and builds on streamable HTTP.